"Can we run this on mythos?" asks the product lead of a code-review bot for game studios. The developer has heard the name but is unsure which model it means, or whether the company may use it at all.

In the Claude API, "mythos" with no version, like "mythos 5.2", means Claude Mythos 5.2, and its model ID is `claude-mythos-5-2`. Access carries a condition: Claude Mythos 5.2 is for verified organizations only. So the developer's first job is to find out whether the company is one. If it is verified, the bot sends `claude-mythos-5-2` as its model. If it is not, the bot should use Claude Fable 5.2 instead, with the model ID `claude-fable-5-2`.